# Comparison: routine letters under two supervision styles

In the legal-clinic plugin of Anthropic's claude-for-legal repository, the clinic's professor chooses a supervision style, and the client-letter skill routes routine client letters accordingly. Routine correspondence may or may not be a flag trigger, depending on that choice. The skill spells out two cases.

| Supervision style | What happens to a routine letter |
|---|---|
| Lighter-touch | It goes out after student review, without a queue step. |
| Formal queue | It queues, even though it is routine. |

**What the styles share.** The skill regards sending a letter to a client as a consequential action. Its gate is the supervision workflow described under `## Supervision style` in `~/.claude/plugins/config/claude-for-legal/legal-clinic/CLAUDE.md`. Reinforcing that gate is the Part 0 role check, which confirms that a licensed supervising attorney owns the clinic setup. In the skill's words, "every letter clears review before it leaves the clinic."

The pre-send list is also common to all letters. It asks for confirmation that the draft was reviewed per the supervision protocol in that file (queue / flag / lighter-touch). It asks that internal review labels, namely `[AI-ASSISTED DRAFT]` and any `[VERIFY]` or `[FACT NEEDED]` tags, have been removed from the copy the client will see. Its final item is that the sign-off matches the jurisdiction's student practice rule for law-student-signed correspondence.

**What the routing does not cover.** The two rows above describe routine correspondence. Bad news is outside the client-letter skill altogether. When a case is closing, a ruling has gone against the client, or the clinic is unable to help, the skill says the message needs thought rather than a template and should be flagged for the professor.